**What kinds of recurring schedule can I use in Claude's beta Deployments API for Managed Agents?**

Currently just one kind, cron. Two types describe a recurring schedule. `BetaManagedAgentsScheduleParams` is the params type, and `BetaManagedAgentsSchedule` is the recurring schedule together with computed runtime timestamps. Each is a discriminated union, which is a type whose value is one of a set of distinguishable variants, but for now cron is the only variant supported in either of them. In practice, any recurring pattern you want has to be expressed as a cron schedule, for which Managed Agents uses the 5-field POSIX format.